**Adding a project's tool folder to the search path**

Sofia's front-end project installs its linter under `node_modules/.bin`, and she wants Claude to call it by name. She planned to paste her entire search path into a startup script as a literal string, assuming a reference to the existing value wouldn't be expanded.

That isn't needed for Bash. A Claude Code SessionStart hook, run when a session starts or resumes, can write to `CLAUDE_ENV_FILE`, the file that persists variables for later shell commands. Each Bash command runs that file's contents as shell code before the command itself, so a line may use anything Bash evaluates:

```bash
echo 'export PATH="$PATH:./node_modules/.bin"' >> "$CLAUDE_ENV_FILE"
```

The `$PATH` reference is evaluated when the Bash command runs the file.

PowerShell differs. PowerShell commands receive these variables in Claude Code v2.1.296 or later, but an unescaped `$PATH` line like this one means they receive none of them.